**Why does the Python client for reading flagged messages take no `api_key`, when listing Safety Cases passes one?** It looks like a typo to me.

It's intentional. Listing Safety Cases passes a Console Admin API key, while on Claude Platform a message read in the beta Safety Cases API uses an access token with the `flagged_messages:read` scope. The SDK and the CLI get that token from your CLI sign-in or your Workload Identity Federation settings, so the constructor stays empty:

```python
client = anthropic.Anthropic()

item = client.beta.compliance.review.items.retrieve("msg_01XFDUDYJgAACzvnptvVoYEL")
```

Check your environment before running it. Unset `ANTHROPIC_API_KEY` and `ANTHROPIC_AUTH_TOKEN`, plus any other variable that overrides the token.